Unfair interference with a plaintiff's right to receive the benefits of a contract is the fourth of five baseline elements, alongside an existing contract, plaintiff's full or substantial performance, occurrence of all conditions for defendant's performance, and harm. The claim is recognized in most states. In California it needs a contract yet stands apart from breach of contract, and in New York it is not an independent tort, being limited to the insurance context. So says the template for breach of the implied covenant of good faith and fair dealing (Restatement (Second) of Contracts § 205; CACI 325) in the claim-chart skill of Anthropic's claude-for-legal repository.